**`.authorizationToken("ghp_...")` is set on each repository resource**

`.authorizationToken("ghp_...")` supplies the GitHub token for one repository mounted in a Claude Managed Agents session (beta). In the Anthropic Java SDK it is called on that repository's `BetaManagedAgentsGitHubRepositoryResourceParams` builder, so a session with two repositories has the call twice. The token is configured apart from the vault, which is the object that holds the GitHub MCP credential and is attached with `.addVaultId(vault.id())`.

```java
.addVaultId(vault.id())
.addResource(BetaManagedAgentsGitHubRepositoryResourceParams.builder()
    .url("https://github.com/org/repo")
    .mountPath("/workspace/repo")
    .authorizationToken("ghp_your_github_token")
    .build())
```